**`client.messages.batches.list()` as a loop target (Anthropic Python SDK)**

`client.messages.batches.list()` is one of the Claude API's list methods, and list methods return their results in pages. Placed in a `for` statement, the call yields items from every page, because the Anthropic Python SDK requests further pages as the loop needs them.

```python
from anthropic import Anthropic

client = Anthropic()

all_batches = []
for batch in client.messages.batches.list(limit=20):
    all_batches.append(batch)
print(all_batches)
```

When the loop ends, `all_batches` holds the Message Batches from all pages, even though the code never handled a cursor.